**Q: Two quick ones for a third-party Claude Desktop deployment: are scheduled tasks Cowork-only, and can I attach files in an SSH session?**

Claude Desktop v1.44121.1 (2026-09-02) covered both for third-party (3P) deployments.

Scheduled tasks stopped being limited to Cowork. The release added local scheduled tasks to the Code tab, matching what Cowork already offered. That included the Scheduled page and this command:

```
/schedule
```

For your second question, the answer is yes: the same release added the ability to attach files in SSH Code sessions. Both additions call for an app at v1.44121.1 or later.